A startup's only engineer is unsure where in her program the transcription bot should actually enter the Zoom call, and what kind of user it should present itself as.

The "Transcription Bot (Linux)" guide in the partner-built Zoom plugin for Claude places the join inside `onAuthenticationReturn`, the callback that reports the Meeting SDK's authentication result. The bot joins only once that result is `AUTHRET_SUCCESS`:

```cpp
void onAuthenticationReturn(AuthResult ret) override {
    if (ret == AUTHRET_SUCCESS) {
        JoinParam join_param;
        join_param.userType = SDK_UT_WITHOUT_LOGIN;

        auto& params = join_param.param.withoutloginuserJoin;
        params.meetingNumber = 1234567890;
        params.userName = "Transcription Bot";
        params.psw = meeting_password;
        params.isVideoOff = true;
        params.isAudioOff = false;
        params.app_privilege_token = obf_token;

        meeting_service->Join(join_param);
    }
}
```

The `JoinParam` uses `userType = SDK_UT_WITHOUT_LOGIN`, and its details go in `param.withoutloginuserJoin`: the meeting number, the bot's name and the meeting password in `psw`. The OBF token, for joining external meetings, is set there too. `meeting_service->Join(join_param)` makes the request.